**Q: I saw something called Statement Auditor on claude.com. What is it for?**

Statement Auditor is a plugin listed in the Claude marketplace on claude.com. According to its listing, it "Audits pre-generated LP statements before distribution." Two conditions in that line define the job. The statements have already been generated by the time the plugin looks at them, and the audit takes place before they are sent out. The LP statements in question are capital-account statements, and the reference they are checked against is the fund's NAV pack, the set of NAV components from which an LP's capital account can be recomputed. The marketplace page carries an "Add to Claude" link for the plugin.